A backend engineer at a travel booking company spent a week trimming prompts so her Claude agent would respond faster. A colleague now proposes stuffing the booking record into the opening message and returning longer search results, which sounds to her like undoing that work.

Both approaches are latency levers on the Claude API, and they make opposite trades. Sending fewer tokens shrinks each call. Prefetching (her code runs the agent's predictable first tool call and puts the result in the first user turn) and bigger pages (each tool lookup returns more rows) add input tokens so the agent makes fewer calls. Each call pays its own time to first token (TTFT), the wait before any response appears, so fewer calls means paying TTFT fewer times. Her agent benefits if it always opens with the same lookup or pages through long results.